If Claude can't send Teams messages in a Team or Enterprise organization, the date the organization added the Microsoft 365 connector may explain it. Organizations that added it before the September 2026 launch of the Teams tools may have them blocked by default, and the admin has to turn them on. The admin need not treat them as one group, because each Teams write tool has its own setting on these plans.